**Security briefing: hardening in Claude Code, July 14 to 15, 2026**

Three consecutive releases tightened three separate surfaces: the shell, subagents and the browser.

**Shell commands (2.1.208, July 14, 2026).** Some users run Claude Code in auto mode or with `--dangerously-skip-permissions`. A catastrophic removal in plain form, for example the one below, triggered a prompt in those modes:

```bash
rm -rf ~
```

Version 2.1.208 applied the same treatment when the removal appeared in a command containing `$(…)`, backticks or `<(…)`. Anyone automating with either mode should expect such a command to stop at a prompt.

**Subagents (2.1.210, July 14, 2026).** The Agent tool is how Claude Code delegates a task to a subagent. Text that a subagent reads can contain planted instructions, an attack called indirect prompt injection. Version 2.1.210 hardened the Agent tool against injection through that route.

**The browser (2.1.211, July 15, 2026).** Claude in Chrome received two file-related changes. Path validation for file uploads was hardened. Separately, the `save_to_disk` option on screenshot actions started working: it wrote the image to disk and returned the path. Earlier versions did nothing with the option, so a workflow that already set it began producing files after the update.

| Surface | Release | Change |
|---|---|---|
| Shell | 2.1.208 | Prompt for catastrophic removals in commands with `$(…)`, backticks, `<(…)` |
| Agent tool | 2.1.210 | Hardened against indirect prompt injection |
| Claude in Chrome | 2.1.211 | Upload path validation hardened, `save_to_disk` functional |